**How small can a custom browser driver be?**

*The browser toolset has a long list of actions. I assumed a driver had to implement all of them. What does a minimal one really contain?*

You override only the members (actions) your browser supports, and the rest are sent to the API as disabled. One method is needed regardless: the state report, `_browser_state` in Python and `browserState` in TypeScript. It returns every open tab and what changed since the last report.

Anthropic's example for the beta browser toolset in the Python and TypeScript SDKs is `MyBrowser`, a subclass of `BetaAbstractBrowserToolset20260801`. It implements `navigate`, `screenshot` and `left_click`, plus the state report. The example runs it with the tool runner and early start, which lets a call begin while Claude's response is still streaming. If the state report raises any exception, the SDK raises `ToolsetUsageError` and the run stops.